**`previous_credential_id` on a rotation**

`previous_credential_id` is a field of the Activity Feed event `ccr_agent_proxy_credential_rotated`, and it holds the `id` that a Claude Tag Bundle credential had before its secret was replaced. The same event's `credential_id` holds the `id` after the change. This event is recorded for replacements made outside the Claude Tag API, which is a beta for Claude Enterprise organizations.